The legal operations manager at a law firm has to brief the head of technology on two things: the chat and desktop tools that lawyers will use, and an internal application that developers want to build on Claude. He hopes one document answers both.

It answers only the first. The FAQ for CIOs and IT leaders in Anthropic's Claude for legal adoption roadmap covers Claude.ai, meaning web and desktop chat, and Claude Cowork, the desktop application. Custom applications built on the Claude Platform have additional configuration options, and those are handled directly with the account team. He can therefore use the FAQ's answers on hosting, retention and access controls for Claude.ai and Cowork, and take the developers' configuration questions to the firm's account team.